A help desk technician receives a ticket from a new hire who cannot sign in when linking her work email to Claude. When a member can't authenticate with the Microsoft 365 connector for Claude, four checks apply.

1. Confirm that the account belongs to a Microsoft Entra tenant and is not a personal Microsoft account.
2. Confirm that her Microsoft 365 license is active.
3. Confirm that admin consent has been granted. This one-time authorization comes from a Microsoft Entra Global Administrator, either through the connection flow in Claude or by manual setup in Microsoft Entra ID.
4. Check whether a Conditional Access policy in the tenant is blocking the connection.

The first two items concern the new hire's own account, so the technician looks up her account type and license. The last two concern the tenant's consent and policies.